A software architect at a travel company has an assistant on Amazon's cloud that can hold a conversation but cannot yet look up bookings. She also plans to split the work among several assistants, one for flights and another for hotels, and needs them to coordinate.

Both needs appear in the listing for AWS Agents, a plugin in the Claude plugin marketplace for building, deploying and operating AI agents on AWS. For the booking lookups, the plugin includes skills for connecting tools to agents, and the listing names two routes for doing so: Gateway and MCP (Model Context Protocol). For the flight and hotel assistants, it includes skills for multi-agent and A2A (agent-to-agent) orchestration, which is the coordination of several agents working together. One plugin, at claude.com/marketplace/plugins/aws-agents, covers both parts of her plan.